The AthenaHQ plugin for Claude supports two ways to authenticate: AthenaHQ OAuth or an API key. Once a user has authenticated, access is limited to the organization and the websites available to that AthenaHQ account. AthenaHQ is a platform for measuring and improving how brands appear across AI answer engines, and the plugin is meant for its authorized users.